Token bills rose at a company that generates subtitle files once its pipeline switched to Claude Opus 5. The logs show the agent checking timings, then checking them again, and then handing them to a helper agent for another look. The system prompt still contains "use a subagent to verify," and the harness (the program that drives the model) runs a separate verification stage written for an earlier model.

Both should come out. Claude Opus 5 verifies its own work without being told to, so explicit instructions such as "use a subagent to verify" or "include a final verification step for any non-trivial task" lead to over-verification. Legacy harness scaffolding that adds separate verification steps has the same effect. Removing the prompt lines and the extra stage reduces wasted tokens with no loss in quality on Claude Opus 5.